**Annotated listing: reading a Python request that carries `input_examples`**

The request below uses the Anthropic Python SDK and Claude Opus 5.6. The numbered comments match the notes underneath.

```python
client = anthropic.Anthropic()

response = client.messages.create(
    model="claude-opus-5-6",
    max_tokens=1024,
    tools=[
        {
            "name": "get_weather",
            "description": "Get the current weather in a given location",
            "input_schema": {
                "type": "object",
                "properties": {
                    "location": {
                        "type": "string",
                        "description": "The city and state, e.g. San Francisco, CA",
                    },
                    "unit": {
                        "type": "string",
                        "enum": ["celsius", "fahrenheit"],
                        "description": "The unit of temperature",
                    },
                },
                "required": ["location"],
            },
            "input_examples": [  # (1)
                {"location": "San Francisco, CA", "unit": "fahrenheit"},  # (2)
                {"location": "Tokyo, Japan", "unit": "celsius"},
                {"location": "New York, NY"},  # (3)
            ],
        }
    ],
    messages=[{"role": "user", "content": "What's the weather like in San Francisco?"}],
)  # (4)
```

**(1) Placement.** `input_examples` belongs inside the tool's own entry in `tools`, beside `input_schema`. The field is optional and its value is an array of sample input objects. It is available on user-defined tools such as `get_weather`, and on some, but not all, Anthropic-schema client tools.

**(2) Purpose.** The API puts these objects in the prompt alongside the tool schema. Claude reads them as patterns for well-formed calls, covering which formats to use, how complex inputs are structured, and when an optional parameter belongs in the call.

**(3) The short example.** New York has no `unit`, and it is still valid because `required` lists only `location`. Each example must satisfy the tool's `input_schema`, and all three do.

**(4) What success means.** A normal response does not certify the examples. The Claude API usually answers an invalid example with a 400 error, but in some cases it skips the check, for instance when the schema contains a `pattern`. Claude then sees the invalid example. Validate each one against `input_schema` in your own code.